**Six possible speedups for our Claude API app, zero evals. How should I order the list?**

Sort by how likely each option is to change Claude's answers, with the least likely at the top. Then mark the ones that most need a quality check, so that anyone reading the list sees where the risk is concentrated.

The top of the list is lower risk, which is different from safe. Without an eval no option is safe, and that includes caching, streaming and limits, because every workload differs. An option that adds no dollar cost can still alter the answers. Treat all six as proposals and label any timings "quality not checked". You can also run `/claude-api build-eval` to get an eval that tests them properly.